**Release status of memory in self-hosted sandboxes**

*GA or beta? Which header? Asking about memory stores in self-hosted Claude Managed Agents sandboxes.*

It's beta. Using memory stores with sessions that run in self-hosted sandboxes is part of Claude Managed Agents, and it is offered as a beta on the Claude API. The beta header that applies is:

```text
managed-agents-2026-04-01
```

The feature lets your own worker download the memory stores attached to a session into your sandbox and sync the agent's changes back. The Claude API is the platform listed for it, and its status there is beta rather than generally available.